A Claude Max subscriber who spends $40 of the plan's $100 Claude Platform credit does not carry the other $60 forward, because whatever is unused expires when the billing cycle ends. A fresh grant follows soon after the plan payment clears, and annual subscribers get theirs month by month. This refresh-and-expire pattern describes the monthly API credits of the Max, Ultra, and Team plans.